**No Permission mode in a Chat conversation**

A colleague told Beatriz, a nurse educator, to switch Claude to manual approval before letting it edit her training sessions in Google Calendar. Her message box shows **Chat** and **Cowork**. She started a conversation in **Chat** and can't find the setting anywhere.

Nothing is missing. When the message box shows **Chat** and **Cowork**, a conversation started in **Chat** doesn't have **Permission mode**. Claude follows the Google Calendar connector's **Tool permissions** there, so those settings are the ones to check. Beatriz goes to claude.ai/customize/connectors/yours, selects **Google Calendar**, and finds **Tool permissions**. Tools that make changes start at **Needs approval**. If she selected **Always allow** for a tool earlier, Claude can use it without asking until she selects **Needs approval** again.